**Avoiding a 400 on the Default picker option**

Managed policies on a Claude apps gateway can give each role its own `availableModels` list, for instance only `claude-haiku-4-5` for a `contractors` group. To keep any role from getting a 400 on the Default picker option, tie Default to the policy's own list rather than to the built-in default. Setting this once in the catch-all policy is enough, since the `contractors` policy inherits the key from it. The key is `enforceAvailableModels`:

```yaml
managed:
  policies:
    - match: {}
      cli:
        availableModels: [claude-opus-4-8, claude-sonnet-4-6, claude-haiku-4-5]
        enforceAvailableModels: true
```